Imagine a role on Claude Platform on AWS whose AWS IAM policy denies `UpdateMemoryStore`, `DeleteMemoryStore`, `CreateMemoryStore` and `ArchiveMemoryStore` (prefix `aws-external-anthropic`). Every write route under `/v1/memory_stores` is closed to it, yet a store's contents can still change through a session. The default access when attaching a store to a session is `read_write`, which lets that session's agent write to the store. The role can make such an attachment if it holds `CreateSession`.